**Q: Since Claude can take different routes through one investigation, I'd guess Anthropic's security team has tried running several at once. Have they?**

Yes, as an experiment. When Anthropic published "How Anthropic's cybersecurity team built a threat detection platform with Claude Code", its Detection Platform Engineering team was experimenting with running multiple investigation strategies in parallel and comparing the results. The work concerns CLUE (Claude Looks Up Evidence), the team's Claude-powered detection and response platform. It follows from the team's acceptance of non-determinism, meaning that the same alert might be investigated differently on different days. Anthropic's reasoning is that sometimes the second path finds something the first missed.